Selling handmade ceramics on Etsy and eBay, and through her own WooCommerce shop, leaves a potter switching between many browser tabs. Her parcels go out with DHL and GLS. She would like to ask Claude about her sales and shipments instead.

AnythingMCP, listed in the Claude marketplace, offers ready-made connectors that turn such services' APIs into tools Claude can use, each added with one click. For e-commerce and marketplaces, they include Etsy, WooCommerce, Magento, Amazon Seller Central, eBay, Kaufland, Vinted and Mercado Libre. For shipping, they include DHL, DPD, GLS, Sendcloud and Shipcloud. All three of her sales channels and both of her carriers appear in those groups, so she does not need to write a connector. One of the listing's sample questions fits her shop: "Which Etsy listings sold last week?"